**Late-night questions that nobody else hears**

A night-shift warehouse worker named Dev has a habit. On breaks he asks an AI about a strange ache in his shoulder, about whether he can cover next month's bills, and about how to phrase an awkward message to his supervisor. He would not say any of it aloud in the break room, and he has started to wonder whether his situation is unusual and where those details go.

The Claude Academy tutorial "What does AI know about me?" starts from his kind of use. Its opening premise is that people sometimes bring AI things they wouldn't broadcast, and it names three examples: medical questions, money worries, and emails they're nervous to send. From there, the 5-minute video asks what the AI actually knows once it has those details. Dev can find it at academy.claude.com/tutorials/what-does-ai-know-about-me.